**Q: The TypeScript Agent SDK result gives me both `ttft_ms` and `ttft_stream_ms`. Aren't they the same latency number?**

They measure different moments. On `SDKResultMessage`, the final `type: "result"` message, `ttft_ms` is time to first token in milliseconds, and it is measured when the first complete assistant message arrives. `ttft_stream_ms` is the time in milliseconds until the first `message_start` stream event, the point at which the response stream opens. `ttft_stream_ms` is the lower of the two, and the gap between them is the time spent streaming the first message.

Both fields are optional and appear only on the success arm (`subtype: "success"`):

```typescript
if (message.type === "result" && message.subtype === "success") {
  const { ttft_ms, ttft_stream_ms } = message;
  if (ttft_ms !== undefined && ttft_stream_ms !== undefined) {
    console.log("streaming first message:", ttft_ms - ttft_stream_ms);
  }
}
```